**My Claude API prompt is about 25k tokens now, mostly one pasted manual. Does it need a different structure than my short prompts?**

Yes. At 25k tokens you are in long context territory, which for Claude means large documents or data-rich inputs of 20k+ tokens. From that size on, structure the prompt carefully to get the best results. Move the manual near the top, and put your instructions, examples and query below it:

```text
[manual text]

[instructions and examples]

[query]
```

Placing long-form data first improves performance across all models. That includes the current ones, such as Claude 4.6 and later models and Claude Haiku 4.5, so the same ordering can stay in place when you switch between them.